**Our verifier loads its key set once at deploy time and never calls the API for keys again. Will that hold up?**

Only until the keys change. On the Access Transparency transparency log (beta, Compliance API), Anthropic can add a signing key next to the current one, and `log_keys` shows such a key after it has begun signing. Two designs cope with this. One fetches `GET /v1/compliance/transparency_log/keys` on every run. The other holds the set locally, as yours does, and re-reads that endpoint whenever a checkpoint signature carries a `key_hash` (the 4-byte key selector at the start of the decoded signature value) that it does not hold. Add that refresh, and accept a key only if it appears in Anthropic's published key fingerprints.